**Recognizing a request as Anthropic's**

Confirming that an incoming request passed through Anthropic is something its source address can do, if the address lies in the outbound ranges `160.79.104.0/21` or `153.61.208.0/20`. Naming the customer behind it is beyond what the address shows, since the ranges are common to all Anthropic customers. One signal to leave out of the check is anything Anthropic's own software updates can change at any moment, and that describes a TLS fingerprint such as JA3 or JA4.